**Q: What actually changes in my back end when I stop using a customer's Claude API key and bill them through a link?**

The credential and the billing setting on each request change. With Linked billing, part of the Claude Platform OAuth beta, the migration has three steps:

1. Link the customer and store their `connection_id` (`ocon_…`), the ID of the record that ties their Claude organization to their user profile.
2. Stop using their key. Bill their requests as your app's operator service account, and set `bill_to: "user_profile"` in `billing_policy`.
3. Delete the API key you stored, and tell the customer that you did.

Weigh two costs first. You pay for Message Batches, Claude Managed Agents, and billable code execution, and the requests run in your organization under your rate limits and data terms.